Three short paragraphs, ending mid-sentence: that was the guidance a marathon course-planning agent got from its stronger model. The developer is puzzled, because the visible text is far shorter than the 1024-token limit he set.

The limit is `max_tokens` on the advisor tool definition (Messages API, beta header `advisor-tool-2026-03-01`), where an executor model consults an advisor model. That cap covers the advisor's total output for each call, meaning its thinking plus its advice text. The executor receives only the text, so thinking can use up much of the allowance unseen. A result that hit the cap reports `"max_tokens"` as its `stop_reason` rather than the typical `"end_turn"`. From a Claude Opus 4.8 advisor:

```json
{
  "type": "advisor_result",
  "text": "Route the first loop along the river, then...",
  "stop_reason": "max_tokens"
}
```

Since 1024 is the minimum allowed value, raising it leaves more room for both thinking and advice.